An Owner who follows the **Configure** link in one of Claude's Slack replies finds some of that channel's admin settings on the Configure page. The same holds for a Claude Tag admin, meaning an Enterprise plan member whose custom role carries the **Claude Tag Admin** permission. Only a portion of the channel scope's settings from admin settings appears there. The place to look on the Claude Tag Configure page is the **Channel settings** card, which belongs to the **Admin** tab.